# Design note: why `Space` has limits as the Claude Code dictation key

Hold mode, the default style of voice dictation in the Claude Code CLI, records while `Space` is down and finalizes the text when it is released. `Space` also has other jobs, and that shapes how dictation behaves.

**Telling a hold from a tap.** Claude Code watches for rapid key-repeat events from the terminal. A lone tap produces no rapid repeat, so it types an ordinary space. A hold takes a moment to detect, and the footer reads `keep holding…` until it changes to `listening…`. The first couple of repeated characters reach the input during this warmup and are deleted once recording activates.

**Yielding to other meanings.** Whether held or tapped, `Space` begins dictation only where the keypress would have typed into the prompt. The transcript viewer uses it to page through the conversation. Vim mode treats it as a command outside INSERT.

**Reaching other inputs.** In hold mode, dictation extends to agent view. With the dispatch input or a peek-panel reply focused, holding the push-to-talk key dictates to a background session.

**What a modifier combination changes.** Rebinding the dictation key to something like `meta+k` has three effects:

- Recording starts on the first keypress, without warmup.
- Dictation becomes possible in vim mode outside INSERT.
- Dictation becomes possible from the transcript viewer, in hold mode.

If the warmup is the only complaint, `/voice tap` also removes it. Tap mode starts with one tap and sends with a second.